**Is it right that Block's AI lead expects remote workstations, rather than laptops, to be a big part of how people work in future?**

Yes, that is his view. Bradley Axen, Head of AI Capabilities at Block, told Anthropic in an interview published October 8, 2026, that it's surprising how much an employee can do on a laptop while not paying attention, including things you'd assume humans won't do because they know better. He said this pushes Block in interesting directions, and he thinks a lot of the future of work is remote workstations. He gave two reasons: remote workstations are easier to secure, and they help with other problems LLMs have, such as filling up disk space.